# Decision guide: Claude Code settings that only tighten

A few Claude Code settings work in one direction: a restrictive value counts even when it comes from a low-ranked place. Any admin source can restrict them, meaning remote settings, an MDM or OS-level policy, or a managed settings file. Developers can restrict them too. Pick the key by goal.

**To turn off one of the three deny-only behaviors,** set `useAutoModeDuringPlan`, `syncClaudeAiSkills` or `syncClaudeAiPlugins` to `false` in whichever admin source is convenient. A developer gets the same effect on their own machine from a `false` in user or local settings. One exception applies to `useAutoModeDuringPlan`: from v2.1.314, a `false` in a user or local file that the developer leaves out with an option such as `--setting-sources` doesn't count.

**To remove the Artifact tool,** set `enableArtifact` to `false`. Project settings can do this as well as user settings, local settings and admin sources. Once a `false` exists in any of them, no source turns the tool back on. The rule needs v2.1.242 or later.

**To limit effort,** set `maxEffortLevel`. When admin sources disagree, the lowest cap wins. A developer who sets a still lower cap in their own settings or through `--settings` gets that lower one, and no source can raise the cap. The rule needs v2.1.267 or later.

| Key | Winning value | Developer levels that also count |
|---|---|---|
| The three deny-only keys | `false` | user, local |
| `enableArtifact` | `false` | user, project, local |
| `maxEffortLevel` | lowest cap | own settings, `--settings` |